# Practice problems: pinning and beta headers in the MCP connector

These problems use the MCP connector, a beta feature of the Claude Messages API, with the Python SDK.

**Problem 1.** You have `mcp_servers` defining `example-mcp`. What must the first of two `client.beta.messages.create` calls pass so that you can pin the server's tools?

*Answer.* It passes `betas=["mcp-client-2026-09-15"]`, `mcp_servers=mcp_servers` and an unpinned toolset, `tools=[{"type": "mcp_toolset", "mcp_server_name": "example-mcp"}]`. The response then starts with an `mcp_tool_listing` block, which holds the server's tools. `mcp-client-2026-11-21` also supports pinning.

**Problem 2.** With that block stored as `listing`, write the toolset for the second call.

*Answer.* Keep `betas` and `mcp_servers` the same, and add a `tools` key:

```python
toolset = {
    "type": "mcp_toolset",
    "mcp_server_name": "example-mcp",
    "tools": [
        {"name": tool.name, "description": tool.description, "input_schema": tool.input_schema}
        for tool in listing.tools
    ],
}
```

**Problem 3.** A teammate sees no reason to fix the list. What risk remains?

*Answer.* The server can change its tools between turns. If an unpinned list changes, the following request can fail the prefix check on thinking blocks, and the API responds with a 400 error.

**Problem 4.** A service written without an SDK must pin tool lists and also add an MCP server partway through a conversation. Write its header.

*Answer.* Betas are enabled by name in the `anthropic-beta` HTTP header, with commas between names. Adding a server mid-conversation takes `inline-tools-2026-09-15` plus an MCP header that supports pinning:

```
anthropic-beta: mcp-client-2026-09-15,inline-tools-2026-09-15
```